**Sign-up from a connector (beta)**

Sign-up from a connector is part of signing in with Claude, a Beta Service. It lets a new user create an account in a developer's application, using their Claude account, while they add that application's connector in Claude. The entry point is a dialog box with the option **Continue with Claude**. People see the dialog box when they add the connector from the Connectors Directory or from a chat suggestion.